Seven platforms carry the text editor tool, the Anthropic-defined tool with which Claude views, creates and edits text files. Two are Amazon Bedrock offerings: Amazon Bedrock and Amazon Bedrock (bedrock-runtime). Two are on Google Cloud: Claude Models on Google Cloud (Anthropic managed) and Claude Models on Google Cloud (Google managed). The remaining three are the Claude API, Claude Platform on AWS and Microsoft Foundry. On each of the seven, the tool is used through the Messages API.